**Settings, disk, and session: the three plugin layers in Claude Code**

Settings, disk, and session are the layers where an installed Claude Code plugin must be present before it gives you a skill you can run.

- **Settings** list the marketplaces (plugin catalogs) you have added and the plugins that are enabled.
- **Disk** means `~/.claude/plugins/`, which holds what Claude Code has fetched and installed.
- **Session** is where loading happens: plugins load at startup, or when you reload plugins.

All three are required.